**Q: I'm new to the Anthropic Terraform provider. Is there a way to have Anthropic write inference data to a bucket in my own cloud account and tie that bucket to a workspace?**

Yes, since version 0.2.0 of the provider (2026-12-15), which added two resource types for this. `anthropic_beta_external_storage` represents a storage bucket in your own cloud account that Anthropic writes inference data to. `anthropic_beta_workspace` attaches that storage to a workspace through `inference_data_privacy`. Both types also come with two data sources each, one that reads a single object and one that reads a list. Anthropic has to enable External Storage for your organization before you can use the storage resource.